In a freight-quoting agent, the second lookup depends on the first: an overweight pallet rules out some carriers. The developer currently makes a separate "what should we do next?" request to Claude after each tool result, assuming that reasoning and tool calls can't share one agent.

They can. On the Claude API, thinking (the work Claude does before it answers) combines with tool use, so Claude reasons after one tool call and before the next. Agent work is among the tasks where thinking helps most, because the answer depends on steps. Anthropic's example "Build an agent that thinks across tool calls" builds such an agent, using inventory as its subject.

One rule is mandatory: during the tool loop, store the thinking blocks from Claude's responses and send them back. Thinking adds no facts that Claude lacks, so carrier rates still have to come from the tools.